**Incident review: the nightly memory export that began failing**

*Background.* A nightly job on the Claude API lists the contents of a memory store, the beta Claude Managed Agents resource that holds an agent's cross-session text documents. It calls `GET /v1/memory_stores/{memory_store_id}/memories` and sets its beta headers by hand.

*What happened.* The job had been sending `managed-agents-2026-04-01`. An engineer learned that memory store calls use `agent-memory-2026-07-22` and appended that value to the existing one. Every listing request then came back with a `400` error.

*Cause.* A memory store request can't carry both betas. The combination is rejected with `400` on the Claude API, on Claude Platform on AWS, and on Claude Models on Google Cloud (Anthropic managed).

*Fix.* The engineer replaced the old value instead of adding to it, so memory store calls now send `agent-memory-2026-07-22` alone. The code that creates sessions was left on `managed-agents-2026-04-01`, since session endpoints use that value even when the request attaches a memory store.

*Did the export logic need changes?* No. The listing endpoint acts identically under either header sent alone: results arrive in a stable order defined by the server, and `path_prefix` and `depth` apply in the same way.

*Follow-up items.*
1. Choose the beta value per endpoint group, with one value for memory store calls and another for session calls.
2. Add a test that fails when both values appear on one memory store request.
3. Record the Amazon Bedrock exception: memory store requests there use `managed-agents-2026-04-01`, and `agent-memory-2026-07-22` must not be sent.